Of the three models named in the README for Anthropic's prompting course on Amazon Bedrock, Claude 3 Opus was called the most intelligent, and Claude 3 Sonnet was also placed above Claude 3 Haiku in intelligence. The course nevertheless runs on the model that the README called Anthropic's smallest, fastest and cheapest. That makes Claude 3 Haiku the model behind the Prompt Engineering Interactive Tutorial - Bedrock Edition.